An infrastructure engineer at a logistics company gets more vulnerability alerts than he can act on. He cannot tell which flagged code can actually be reached, and he hesitates to roll out updates quickly in case one breaks something.

Anthropic's guidance "Preparing your security program for AI-accelerated offense" offers a practical tip for each worry, under its advice on handling a much higher volume of vulnerability reports. For the first, it suggests looking into open source software and third-party services that evaluate the reachability of vulnerable code. For the second, it suggests building automated processes that continuously deliver new software updates to IT and production infrastructure. Regression testing on those updates is the piece that addresses his hesitation, because Anthropic describes it as the way to gain confidence that updates can be deployed quickly.